# Design note: where configuration comes from in a Claude Code cloud session

**Problem.** A project builds on a developer's laptop thanks to tools and settings installed there. A Claude Code cloud session runs on a cloud VM and uses the repository only, so that local configuration is not available to it.

**Mechanism.** The cloud environment is the saved configuration that controls what network access Claude has during sessions and what runs when a session starts. In an Anthropic-hosted session it affects the first two stages: after the clone to an Anthropic-managed VM, the setup script runs if configured, and then internet access is set from the environment's access level. Claude's edits, test runs, and branch push to GitHub follow.

**Starting point.** The first environment is named **Default**. Pro, Max, and Ultra users receive it automatically. Team and Enterprise users either have it created by claude.ai/code or complete the **Create your first cloud environment** form with **Create & finish**, keeping the prefilled name and network access. **Default** uses **Limited** network access, which reaches common package registries and other allowlisted domains.

**Options for a project:**

| Need | Approach |
| :- | :- |
| A first project | Use **Default** as is |
| Other network access, environment variables, or a setup script | Edit **Default** or create additional environments |
| Work running on the organization's own runners | A self-hosted environment, where the operator configures network boundaries, setup, and push behavior |
| Your local config, tools, or environment | A local session, or a local session with Remote Control |

In the last row, code runs on your machine and uses your machine's network. Remote Control adds the ability to chat with that local session from claude.ai or the mobile app.